A bookkeeping agent on Claude Haiku 4.5 reasons, calls ledger tools, and then waits for the accountant to type a follow-up. Each typed follow-up wipes out much of the conversation's reuse savings.

With Claude prompt caching, passing a non-tool result (such as a typed message) to a request with thinking has a model-specific effect on the messages cache. It stays valid where thinking blocks, Claude's earlier reasoning, are preserved by default: Claude Opus 4.5 and later Opus models, Claude Sonnet 4.6 and later Sonnet models, Claude Haiku 5.5, and every Claude Fable and Claude Mythos model.

On other models, Claude Haiku 4.5 included, all previously cached thinking blocks are stripped from context, and messages following them are removed from the cache. The tools and system caches remain valid either way. Moving the agent to Claude Haiku 5.5 keeps the messages cache valid across typed follow-ups.